**New to this. What file do I need from our network people before I can make the tunnel images trust their intercepting proxy, and what do I call it?**

Ask for their copy of the forward proxy's root certificate authority (CA) certificate. For a Claude Enterprise MCP tunnel, you prepare it like this:

1. Start with an empty directory.
2. Save the certificate there in PEM format.
3. Name it `forward-proxy-ca.crt`.

Look inside the file before you build. It must contain no private key and no CA other than the forward proxy's. The Dockerfile that you write next goes in the same directory and copies the certificate into the `tunnel-gateway` or `tunnel-client` image under that exact file name.